# Timeline: Advantage Solutions' path from scattered AI experiments to Claude Enterprise

Advantage Solutions provides retail services to consumer packaged goods brands and retailers in North America. Anthropic's customer case study describes the company's adoption of Claude in the following order.

**Going into 2026.** AI experiments were running in pockets of the company, and none had a central owner. One business unit that handles product demos had automated 90% of its scheduling for thousands of daily shifts, while most other teams were still experimenting independently. The company manages roughly 70 million frontline labor hours a year.

**Early 2026 (Q1).** Advantage commissioned an enterprise AI diagnostic with Tenex, an AI transformation firm. The diagnostic found more than 50 active AI use cases at varying levels of maturity. It also made clear that the company needed governance, fluency and a clearer set of priorities.

**After the diagnostic.** Advantage began deploying Claude Enterprise across workforce operations, finance and corporate communications, with the aim of redirecting manual hours toward training and customer-facing work.

**Training, round one.** The executive leadership team went through Claude training before anyone else in the company.

**Training, round two.** Once the executives had finished, the next layer of senior leaders attended a three-hour Claude session. In total, more than 150 senior executives and leaders were trained, including the CEO.

**Pilot and scale-up.** A 150-person, executive-led pilot validated Claude before the company scaled it to thousands of users.

**At the time of the case study.** The number of AI use cases surfaced organically across the business had passed 100, up from 50 when the diagnostic was run.